**Q: Our MCP client auto-detects the open project. Is it fine to quietly hand that folder to every server as a root?**

Automatic detection is fine, but doing it silently goes against the guidelines. In the Model Context Protocol (MCP), roots are the filesystem locations a client exposes to servers as relevant, and clients that support them SHOULD prompt users for consent before exposing roots to servers. Three more recommendations apply: provide a clear user interface for managing roots, validate that a root is accessible before exposing it, and monitor for root changes.

Roots is deprecated as of protocol version `2026-07-28`. If this is a new client, it SHOULD NOT adopt the feature; if it already has it, it SHOULD migrate to tool parameters, resource URIs, or server configuration.